**The `$` argument in a Claude Code mod test**

`$`, the first argument of a test function from `claude-code/testing`, belongs to the test and acts as Claude Code. It is not the mods API object that a hook receives, even though both are written `$`. Calling one of its methods fires the event with the same name, routes it through the mod's hooks, and resolves to the result:

```typescript
await $.tool.call({ tool: 'Bash', command: 'ls' }) // fires tool.call
```

`$.command.run`, `$.prompt.submit`, `$.session.start`, and `$.turn.complete` follow the same pattern. `$.classic.Stop` and the remaining `$.classic` methods fire a settings hook event.